**Q: I assumed Claude Code would merge the changes if two teammates touched the same file. One teammate's edits seem to be gone. What happened?**

Two teammates editing the same file leads to overwrites, which would explain the missing edits. Teammates in a Claude Code agent team are separate instances that work independently under a lead session, so the protection comes from how you divide the work.

Break it up so that each teammate owns a different set of files. For a change that spans layers, for example, one teammate can own the frontend, another the backend, and a third the tests. If the job centers on same-file edits, a single session or subagents are more effective. Agent teams are experimental and need `CLAUDE_CODE_EXPERIMENTAL_AGENT_TEAMS=1`.